**I started a long conversation with Claude on my laptop and now I'm heading out. Do I have to copy everything over to my phone to keep going?**

No copying is needed. Claude is available through web, desktop, and mobile apps, and your conversations sync across devices. The discussion you began on your laptop, whether in the browser or in the desktop app, will be there when you open the Claude mobile app. The same holds in the other direction: a conversation that begins on mobile carries over to the web and desktop apps, so you can use whichever of the three suits where you are.